Token-cost charges for continuous monitoring can begin in two ways for a project moved to the latest version of Claude Security, according to Anthropic's changelog entry of November 23, 2026. In the first, a project whose schedule was switched on normally starts continuous monitoring without anyone acting. In the second, the project shows up paused and its owner enables continuous monitoring by clicking "Resume scans." Both routes are billed at token cost.